An IT administrator at a large firm hears that staff cannot get answers when the needed paragraph sits on page forty of a long document or is split across several files. Her company is on the Claude Enterprise plan. Google Docs cataloging, described in Anthropic's April 15, 2025 announcement, is meant for this. Claude Enterprise plan administrators can enable it for the entire organization to improve Claude's retrieval quality and accuracy. When cataloging is on, Claude uses a specialized index of the organization's documents to find information, even when it is buried in lengthy documents or scattered across multiple files. Turning it on is the administrator's action, and it applies organization-wide.